The `multiagent_20261001` type doesn't carry over when self-hosted Claude Managed Agents is rolled back from 0.20.0 by redeploying an older release. That release either refuses the agent's sessions or drops its subagents. The correction depends on the agent: one with subagents gets its `multiagent` type changed to `coordinator`, and one with no subagents has `multiagent` removed. Apply the edit while 0.20.0 is still running.